An energy company's incident-response assistant runs on Amazon Bedrock, and a sister division wants a copy on Google Cloud. The lead engineer asks whether the handling for declined requests rests on something stable in both places.

It does. Refusals and fallback, the Claude Platform feature covering requests that a safety classifier declines (`stop_reason` set to `refusal`) and retries on another model, is marked stable on seven platforms:

- Claude API
- Amazon Bedrock
- Amazon Bedrock (bedrock-runtime)
- Claude Platform on AWS
- Claude Models on Google Cloud (Anthropic managed)
- Claude Models on Google Cloud (Google managed)
- Microsoft Foundry

The stable label doesn't extend to every retry method. Server-side fallback, in which the API retries inside one request, is still in beta. So is client-side fallback, a single setting on the SDK client. The third approach is a retry that the team writes itself.